**We load messages into our own classes, save them, then rebuild the JSON for Claude Opus 5.5. We never intentionally edit history, so we're safe, right?**

Intent doesn't matter to the check. With preserved thinking, the Claude API recomputes what each `thinking` block's `signature` recorded from the conversation as you sent it. If an SDK or domain-model round trip alters earlier messages, the later blocks no longer match. The migration workflow classes this drift as Tier 1, accidental. The other Tier 1 cause is a system prompt re-rendered with per-request content, such as a date, a counter or live state. Both have the same remedy: remove the edit. Nothing about the product needs it, and it is a one-time fix.